To make a change to a Claude Managed Agents (beta) memory conditional on its content being what the caller expects, the update request can carry a SHA-256 content hash. A mismatch produces a `409` response of type `memory_precondition_failed_error`. The hash travels in the `precondition` object, written `{"type": "content_sha256", "content_sha256": ...}`. That object is optional and belongs to `update` (UpdateMemory) alone among the operations on a memory store's documents.